External Storage appears in several Admin API sensitive actions, each sent with an `org:admin` access token by default in a Claude Console organization. The paths below start after `/v1/organizations`. The first line or two create or change External Storage, the third activates it, the two `inference_data_privacy` requests set a workspace's External Storage or human review, and the last applies when the workspace has External Storage attached.

```
POST /external_storage
POST /external_storage/{external_storage_id}
POST /external_storage/{external_storage_id}/activate
POST /workspaces                  with inference_data_privacy
POST /workspaces/{workspace_id}   with inference_data_privacy
POST /workspaces/{workspace_id}/archive
```